**Attach Bundle (Claude Tag API, beta)**

Attach Bundle, part of Anthropic's beta Claude Tag API, attaches a Bundle to a Slack channel or a Slack workspace. A Bundle attached to a workspace can be used in that workspace and in every channel in it. The channel or workspace must already be set up, since attaching never sets a channel up. A group direct message takes no Bundle, and the request returns 400.

```
POST /v1/organizations/claude_tag/bundles/{bundle_id}/targets
```